HTTP vals, cron/intervals and SQLite are among the areas covered by platform skills in one Claude marketplace plugin. Those skills come packaged together with the Val Town MCP server, and the stated purpose of the bundle is building and deploying on Val Town. It is the Val Town plugin, listed on the Plugins page at claude.com/marketplace/plugins.